A parent organization with three linked organizations beneath it has three valid targets for reading enforced settings through Anthropic's Compliance API, not four. The parent organization is excluded, and only the organizations linked under it can be queried. To see what is in force for one of them, place its UUID in `GET /v1/compliance/organizations/{org_uuid}/settings`. The API reference names this operation Get effective organization settings, and a single request reports on a single organization.